A real-time yes or no on each inference request in a user's conversation is something a Claude Enterprise organization can obtain from its own HTTPS security server, or from one its vendor runs. On `allow`, inference proceeds normally, and on `deny`, the request is rejected. With **Check files** turned on, the server also rules on certain claude.ai uploads before they are stored, through file checks, which are in beta and do not cover every upload. The feature that delivers these per-request and per-file verdicts is Inference hooks.